**Q: I'm new to this. Do I need to learn special commands to use Webex inside Claude, or can I just type what I want?**

You can type what you want in ordinary language. The Webex for Claude listing in the Claude marketplace, which presents the Webex Suite MCP, shows users making plain requests. For meetings, its sample prompts include "What meetings do I have this week?" and "Summarise my last team meeting." For messaging, one reads "Find all my unread messages for today". For Vidcast videos, it offers "Find Vidcast videos about the new product onboarding." The integration does list named tools, such as `webex-list-meetings`, but none of the example prompts mentions a tool by name.